Crossword constructors chime in while an assistant tests fill words against a dictionary. The developer wants Claude Sonnet 5.5 to see how much budget is left and plans to append a remaining-budget line after each tool result.

A home-made token or budget countdown should be left out of interactive sessions where users can type mid-turn. Text arriving right after tool results can lead Claude Sonnet 5.5 to treat a genuine user message as prompt injection, meaning malicious instructions hidden in content it reads, and then ignore the message or ask for confirmation.

Task budgets (in beta) add a similar countdown, and they haven't been seen to cause this misread, which makes them the better fit here. That is an observation and not a guarantee: if the misread shows up while a task budget is set, try running the session without one.